**Can a Claude Code mod's `ui.render` hook target just one part of the UI?**

I only care about panes. Do I have to branch on every render event by hand?

**Answer:** No. Give `on` a filter as its second argument. Claude Code calls this filter a matcher, and it picks the render site, meaning the place in the interface where your hook draws, such as a pane, the band above the prompt, or the spinner. With `{ component: 'Pane' }`, the hook runs only for panes:

```javascript
on('ui.render', { component: 'Pane' }, async ($, e, next) => {
  return next(e)
})
```

Swap in another site name, such as `'AbovePrompt'` or `'Spinner'`, to draw somewhere else.